**Is there a separate vision endpoint or a special "upload photo" method in the Claude TypeScript SDK? I've looked through the client and can't spot one.**

Vision goes through the same call as plain text: `client.messages.create` in `@anthropic-ai/sdk`. What changes is the user message. Make its `content` an array of content blocks, with an `image` block for the picture and a `text` block for your question. The image block's `source` object says where the picture comes from, and it can be a URL or base64-encoded data.

```typescript
import Anthropic from "@anthropic-ai/sdk";

const client = new Anthropic();

const response = await client.messages.create({
  model: "claude-opus-5-6",
  max_tokens: 16000,
  messages: [
    {
      role: "user",
      content: [
        {
          type: "image",
          source: { type: "url", url: "https://example.com/image.png" },
        },
        { type: "text", text: "What colors dominate this picture?" },
      ],
    },
  ],
});
```